The shopping agent in anthropics/commerce-agents is divided into three pip packages and one directory. `shopping-agent-core`, imported as `shopping_agent`, holds the shopping types, `StorefrontBackend`, prompt, tool contracts, gates and executor. `shopping-agent-runtime`, imported as `shopping_agent_runtime`, provides `ShoppingAgent`, the turn loop on the Messages API. `shopping-agent-sdk`, imported as `shopping_agent_sdk`, runs the agent on the Agent SDK with a console. The directory `shopping-agent/managed-agents/` carries a manifest and a storefront MCP server for Managed Agents.

```python
from shopping_agent import ShoppingAgentConfig
from shopping_agent_runtime import ShoppingAgent
```